Ingrid debugged her travel-booking Model Context Protocol (MCP) server in a browser all week. Now she wants to script the same checks, and she expects to redo her connection settings, keep a second configuration file, and chase differences in how the two tools connect.

The MCP Inspector spares her that duplication. Its Web client (the default), CLI client (`--cli`) and TUI client (`--tui`) are built on one shared core, so a connection behaves identically across them. They use the same transports, the same configuration files and the same OAuth state on disk. They also negotiate the protocol era, meaning legacy versus modern 2026-07-28 operation, in the same way.

Command-line flags are a separate matter. Each client defines its own, and the three sets are not all the same, so Ingrid checks `mcp-inspector --cli --help` when she moves to scripting.